**Q: I'm adapting Anthropic's `k12-lesson-differentiation` skill and want to know where English teacher plans tend to blow past their length limit. Any known culprit?**

The skill's English language arts reference names one. It says the most common overrun is a Worksheet tasks line that restates student-material content instead of naming it. Worksheet tasks is the row of the teacher plan's Tier Design table that lists, in order, every task printed on a tier's student material. It is limited to 40 words per cell and should name items, for example "First read (annotation guide), Central-idea organizer, Summary". Copying out what each task says is what pushes the plan beyond its budget of about 1,200 rendered words, or 3 pages.